Claude Sheets, the spreadsheet built into Claude (beta, on Pro, Max, Ultra, Team, and Enterprise plans), gives better results when your request carries some context. Tell Claude what the sheet is for and what you want to track in it. If you already have the numbers, hand them to Claude as well, so that the sheet is built from your own data.